**Q: Our developers keep wiring random MCP servers into Claude Code. I'd love to limit that, and ideally hand everyone the two servers we've vetted. We're on Claude Enterprise. Is that one setting or several?**

Those are two separate mechanisms. To control which MCP (Model Context Protocol) servers Claude Code may use, Claude Enterprise admins set `allowedMcpServers` and `deniedMcpServers`. To deploy pre-approved MCP servers across the whole organization, they use `managed-mcp.json`, which is where your two vetted servers belong.

Claude Console/API has no native UI for either task. A Console organization has to push the settings to developer machines through MDM (Jamf, Intune) or config management such as Ansible or Puppet.